**Terminal panel tools in Claude for Government**

**Terminal panel tools**, an Integrations setting on the Claude for Government **Config** page, lets Claude run commands in the Code tab's Terminal panel in Claude Desktop. It is on by default. These commands run as the user, outside of Claude's sandbox. On macOS and Linux, Claude Desktop 4.23118.0 or later lets Claude only read the panel in local sessions wherever the **Allowed network hosts** or **Allowed workspace folders** setting restricts access. Turning off **Shell commands** turns these tools off as well.